**A colleague mentioned "the 4Ds" from an Anthropic course for teachers. I assumed one of them was "Design" or "Data." What are they really?**

Neither word is on the list. The 4Ds of the AI Fluency Framework are Delegation, Description, Discernment, and Diligence. Your colleague may have meant "AI Fluency for educators" on Claude Academy, which explains how these four apply to teaching practice. Being able to give that explanation yourself is one of the course's stated learning outcomes. Course design does come up, which may explain the mix-up, but as something you apply the 4Ds to. It isn't one of the four.